**Values for a no-internet sandbox in self-hosted Claude Managed Agents**

*What YAML cuts off internet for sandbox pods? Kubernetes, Helm install.*

Set the egress mode, which controls what sandboxes can reach, to `closed`. Open `cma-values.yaml`, the values file for the sandboxes chart, and swap out the entire `egress` block for this one:

```yaml
egress:
  mode: closed
  closed:
    hosts:
      - name: cma-server.cma-server.svc
        address: 10.96.0.20   # your server's address
  cmaServer:
    pods:
      namespace: cma-server
      matchLabels:
        anthropic.com/role: server
    port: 8400
```

The `10.96.0.20` value is a placeholder for the cluster IP of your own server Service. It is needed because closed sandboxes have no DNS. The `cmaServer` part opens the path to your server pods: those in namespace `cma-server` labeled `anthropic.com/role: server`, on port 8400.